A paralegal is helping an attorney answer a rejection. The attorney asks for the history of a related application, the arguments its applicant made, a comparison of two examiners, and something that can be saved and passed along.

The IP Author plugin for Claude covers each of these requests. It lets users inspect application file wrappers, which are the records of an application's examination, as well as claims, citations, specifications and response arguments. The paralegal can read the file wrapper for the history and the response arguments for what the applicant said in reply. IP Author also lets users compare examiners, and it lets them prepare downloadable research artifacts, which gives the attorney a file to keep. The plugin's prosecution data is US data. IP Author's marketplace listing describes the output as research support, not legal opinions, to be reviewed by qualified counsel.